A property management company's tool drafts multi-year maintenance plans for apartment buildings, and its developer is about to point it at Claude Fable 5. The HTTP client gives up after a short wait, the answer arrives in one piece, and the screen shows nothing in between.

That setup suits quick replies, but on Claude Fable 5 a single request on a hard task can run for many minutes at higher effort settings. Effort is the primary control for trading off intelligence, latency, and cost.

Three parts of the application need adjusting before the migration:

1. **Client timeouts**, so that a long request is not cut off.
2. **Streaming**, which needs revisiting with turns of this length in mind.
3. **User-facing progress indicators**, so property managers can tell that work is continuing.